`ORDER BY` is the sorting construct of JQL, Jira's issue search syntax. It takes a field, optionally followed by `ASC` or `DESC`, and further fields can be added after commas. The JQL reference of the jira-api skill in `anthropics/claude-tag-plugins` presents it together with the logical tools for joining conditions, which are `AND`, `OR`, `NOT` and parentheses.

```
ORDER BY <field> [ASC|DESC], <field> ...
```